**Security risk of `sandbox.filesystem.disabled` in Claude Code**

`sandbox.filesystem.disabled`, the Claude Code setting that skips the sandbox's filesystem isolation, lets sandboxed commands write to every location that you can write to. Those locations include shell startup files, executables on `$PATH`, and the user settings file `~/.claude/settings.json`. By changing such files, a command can widen its own access. Turning on the `allowManagedDomainsOnly` setting does not remove this risk. Set the key to `true` only for workloads you trust.